**Q: I want my app to react as soon as somebody schedules a Zoom meeting. What should I listen for on the WebSocket, and what details come with it?**

Listen for `meeting.created`, the Zoom WebSocket event triggered when a meeting is scheduled. The event reference in the partner-built Zoom plugin for Claude gives this sample:

```json
{
  "event": "meeting.created",
  "payload": {
    "account_id": "abcD3ojkdbjfg",
    "object": {
      "id": 1234567890,
      "uuid": "abcdefgh-1234-5678-abcd-1234567890ab",
      "host_id": "xyz789",
      "topic": "Weekly Team Sync",
      "type": 2,
      "start_time": "2024-01-25T10:00:00Z",
      "duration": 60,
      "timezone": "America/Los_Angeles"
    }
  }
}
```

In that sample, the event-specific data in `payload.object` has eight fields: `id`, `uuid`, `host_id`, `topic`, `type`, `start_time`, `duration` and `timezone`. The meeting actually beginning is a different event, `meeting.started`.